**We route traffic across Claude Opus 5, Sonnet 5 and Haiku 5.5 with the same tools. What fixed token cost should I pencil in for each?**

The fixed part is the system prompt that the Claude API includes automatically to enable tool use when you provide at least one tool. Its size depends on the model and on `tool_choice`:

| Model | `auto` or `none` | `any` or `tool` |
| :-- | :-- | :-- |
| Claude Opus 5 | 286 tokens | 406 tokens |
| Claude Haiku 5.5 | 286 tokens | 406 tokens |
| Claude Sonnet 5 | 354 tokens | 474 tokens |

Claude Sonnet 5 is 68 tokens higher than the other two in both columns. Tokens from the `tools` parameter and from `tool_use` and `tool_result` blocks come on top of these counts.